**Showing your own spinner tips in Claude Code**

To supply custom text for Claude Code's spinner tips, list the strings in an array called `tips`. To have only those strings appear, with the built-in tips left out, also set `excludeDefault: true`, which is optional. Both belong to the setting introduced in Claude Code 2.1.45 under the name `spinnerTipsOverride`.

```json
{
  "spinnerTipsOverride": {
    "tips": ["Keep commits small", "Read the diff before merging"]
  }
}
```